A clinical professor who runs a housing clinic opens a student's first draft and sees a warning tag on every case it cites. The note at the top says that none of the sources were checked. She wants to know whether the setup is broken.

Nothing is broken. The README of Claude for Law School Clinics, the legal-clinic plugin in Anthropic's claude-for-legal GitHub repository, says to connect a legal research tool first, because the citation guardrails depend on one. With no research tool connected, the plugin tags every citation `[verify]`, and the reviewer note above each deliverable records that the sources weren't verified.

The plugin works either way. Connecting one of its research connectors, CourtListener or Descrybe, lets it do more of the verification for her and her students.